**Checking a Claude Tag weekly status digest before forwarding it**

A Claude Tag weekly status digest, the draft that Claude posts in a team's channel from the week's threads and their linked tickets and pull requests, needs one check before it is forwarded. For anything the digest lists as still open, open the ticket behind it and confirm its state. The person forwarding the post, typically the project lead, should finish this check first and send the digest on afterward.